**Q: I'm brand new to this. What do I need to have in place before I can try Claude Models on Google Cloud (Google managed) from my laptop?**

Begin with a Google Cloud project that is able to use Agent Platform, since Google runs this Claude offering as part of Agent Platform. Google Cloud's page "Anthropic Claude models on Agent Platform" walks through the project setup.

Because you're developing locally, you also need the gcloud CLI, Google Cloud's command-line tool, installed on the laptop. Those two items are the base. On top of them, the identity that makes the calls needs Google Cloud credentials and an IAM role containing the `aiplatform.endpoints.predict` permission.